**Q: What is `earlierNames`? I'm upgrading self-hosted Claude Managed Agents on Kubernetes from 0.15.0 and I've never set it.**

It's a value that `helm upgrade` requires once you come from 0.15.0 or earlier, where `cma-onprem` was the name for what is now `cma-server`. It goes in the server values file (`cma-server-values.yaml`), and the right value depends on what your server's Deployment is called:

* Deployment named `cma-onprem`: set `true`.
* Deployment named `cma-server`: set `false`.

For a Deployment named `cma-onprem`:

```yaml
earlierNames: true
```

Choosing `true` means that the commands you run must use the earlier object names. Don't treat the value as a one-time migration flag, either. It stays in the file for later upgrades.